REVIEW.md in anthropics/terraform-provider-anthropic covers the case where CI's `breaking-changes` job cannot see a class of break at all because it happens while the provider is talking to the API. The reviewer then asks for a provider test instead of a new check in `tools/tfcompat`, the tool behind the job. The file lists `Configure`, `Create`, `Read`, `Update`, `Delete` and `ImportState` as the places where the provider talks to the API.